"Zero Trust for AI agents" is a guide that Anthropic published on May 27, 2026, under its Claude Security product. Its intended readers are security and risk leaders. The guide sets out a practical security framework for deploying autonomous AI agents in the enterprise, and it has three broad subjects: the new threat landscape, a tiered Zero Trust architecture, and defensive operations built for AI-accelerated attacks.